Priya runs procurement for a network of physical therapy clinics. She is comparing ways to bring Claude into the business and wants to know which of them Anthropic offers a HIPAA agreement for.

The agreement she is looking for is Anthropic's Business Associate Agreement (BAA). Anthropic provides it for its HIPAA-ready commercial services, such as use of its first-party API, Claude in Microsoft Foundry, and Claude Enterprise plans. Priya can shortlist from these: the API or Foundry for the clinics' software team, and an Enterprise plan for staff.

She should also plan around the conditions that come with it. As part of the BAA, customers of the HIPAA-ready services are subject to certain configuration requirements, and to limitations on which features and integrations are available. Her comparison should therefore go feature by feature, since not everything in a product is covered.